An IT consultant leaves a good Thursday meeting with a dental office and plans to write a polished summary over the weekend.

The outreach-composer skill in Anthropic's Small Business plugin advises against waiting. It holds that same-day timing matters more than polish here: a short, accurate recap sent within hours beats a careful one sent Monday.

Its post-meeting follow-up sequence is 2 messages over 10 days. The first goes out on day 0, the same day as the meeting, and states what was agreed, what happens next and who does what, with a ceiling of 100 words. The second goes out on day +7 if nothing has moved, and names the specific next step in at most 50 words.

If the consultant promised a proposal in the meeting, the sequence does not try to cover it. It hands off to the `proposal-builder` skill.